A corporate development manager must show the board which parts of an industry her analysis counts, which it leaves out, and why. She is unsure what belongs on that one slide.

Anthropic's Pitch Agent plugin calls this a market definition slide. According to the Content Mapping Reference in its pitch-deck skill (repository anthropics/financial-services), such a slide typically has four content areas: segments included in scope, with examples or key players; segments excluded from scope, with examples; the market definition text; and a scope rationale or justification. Its formatting principle is that the parallel included and excluded sections should use matching formatting. These are typical areas, and the reference says a specific template may vary and its actual structure should always be followed.